A marketing test that fails still yields valuable information, and one that merely confirms the status quo is not a failure, since it strengthens confidence in what the team already does. Every test and result should be recorded whatever the outcome, and the learnings passed around the team. This advice belongs to the testing best practices in the performance-report skill of Anthropic's Marketing plugin.